The advice delivery event in Claude Managed Agents (beta) is `agent.thread_message_received`, which brings the advisor model's guidance to the session's primary thread. It takes the role that `advisor_tool_result` blocks play for the advisor tool on the Messages API. Its timing isn't guaranteed: it may arrive after the advisor thread has emitted `session.thread_status_idle` and `session.thread_status_terminated`. A client shouldn't read either status event as confirmation that the advice has been delivered. Advisor models are not available on Amazon Bedrock.